An admitted student trying a practice opinion before orientation has no note-taking system yet and has recorded no preference about layout. She wants to know which headings she will be handed.

When no format preference has been captured, the case-brief skill in the claude-for-legal law-student plugin uses a default Markdown template. It opens with the case name and cite, followed by these labeled parts (most prompts omitted here):

```markdown
## [Case Name], [cite]

**Court:** [court, year]

**Facts:**

**Procedural posture:**

**Issue:**

**Holding:**

**Reasoning:**

**Rule:**

**Notes:**
```

Court records the court and year. Notes is the place for a dissent worth knowing, whether the case is distinguishable on its facts, and how the professor emphasized it. She fills in each part herself, and the skill reviews what she writes.